**Q: Another team at my company has a mostly idle Google Cloud project that their own Anthropic organization uses. Could we borrow it for our EFS customers?**

Ask your Anthropic account team before touching it, since a project used by another of your Anthropic organizations needs that conversation first. The same goes for setups with domain-restricted sharing or VPC Service Controls.

"Mostly idle" is also a problem. For Enterprise Frontier Safeguards (EFS, in beta) on Claude models on Google Cloud (Google managed), the project must have no production traffic, because its requests can be refused while setup is under way. It should serve only end customers who have EFS, and you need the Owner role on it.